# Tiered Lookup in the Productivity Plugin's Memory System

Anthropic's productivity plugin, published in the GitHub repository anthropics/knowledge-work-plugins, includes a skill named memory-management. It divides what Claude knows about a workplace into two tiers. `CLAUDE.md` is the hot cache, a short file of the most-used entries. The `memory/` directory is the full knowledge base.

The hot cache is small by design. The skill keeps `CLAUDE.md` under about 100 lines and calls this the "hot 30" rule. The file holds the top ~30 frequent contacts, the ~30 most common acronyms and terms, and only those projects that are active.

Every request is meant to be decoded before Claude acts on it. The skill sets out four steps in a fixed order:

1. Check `CLAUDE.md`, which is meant to cover 90% of cases.
2. Search `memory/glossary.md` if the hot cache has no entry.
3. Open `memory/people/` or `memory/projects/` when rich detail is needed.
4. Ask the user about a term that remains unknown, and learn it.

The skill's name for starting small and reading deeper on demand is progressive disclosure. Claude loads `CLAUDE.md` to parse any request quickly and goes into `memory/` when carrying out the task calls for full context.

Direct questions follow the same order. When a user asks "who is X" or "what does X mean", the skill instructs Claude to look in `CLAUDE.md` first and then in `memory/` for full detail. If neither has an answer, the prescribed reply is: "I don't know what X means yet. Can you tell me?"